**Handling spend, access, and sharing by team**

Suppose an admin of a Claude Enterprise organization wants everyone in a department to have the same per-user spend limit, perhaps with a single monthly budget for the whole department on top. The admin also wants the department's capabilities to come from custom roles, and wants a shared project, skill, or plugin to reach whoever is currently in the department, even as people join and leave. All three needs are met by groups, the Enterprise plan feature for organizing members by team, department, or any other grouping that fits.